Cleaning up responses seemed harmless to the author of a wrapper library used by fitness-coaching apps. The wrapper drops content blocks with no visible text and discards response fields it has no type for. Apps on Claude Haiku 5.5 that store the cleaned output and send it back are no longer returning assistant turns exactly.

On Claude models with preserved thinking, callers must send back the whole `content` array of each response, in order. A thinking block whose text is empty is complete, because its `signature` holds the reasoning in encrypted form. An app can't return a block that it never received, and an altered history can fail the Claude API's prefix check with a 400 error.

A library, proxy, or gateway should therefore hand empty-text thinking blocks back to the caller. It should also return the `input_transformations` array and not filter it out.